A developer deciding which calls a Zoom App can make should look first at the surface it is loaded in, its running context. In the main client panel (`inMainClient`), Zoom Phone (`inPhone`) and Team Chat (`inChat`), Meeting APIs are not offered. Layers full-screen (`inImmersive`) and camera mode (`inCamera`) offer them in limited form. The meeting sidebar (`inMeeting`), webinar sidebar (`inWebinar`) and Collaborate mode (`inCollaborate`) offer them fully. One group works in every one of these eight contexts, the User APIs, as the Zoom Apps SDK reference in the partner-built Zoom plugin (Anthropic's knowledge-work-plugins repository) records.